**How do I get a Slack channel registered with Claude Tag from a script instead of clicking through claude.ai?**

Call the Set Up Slack Channel endpoint of the Claude API, which is one of the beta organization endpoints:

```
POST /v1/organizations/claude_tag/slack_channels
```

The request sets the Slack channel up for Claude Tag and returns the channel along with its identifier, which starts with `slch_`. In the body you name the channel with a `slack` object that holds Slack's own `channel_id` and `workspace_id`. Two headers are accepted and both are optional: `anthropic-version`, a string, and `anthropic-beta`, an array of beta values.